"Prompt notes" is a part of the single loop plan (`PLAN.md`) in the as-tool run of the support-desk example in anthropics/single-agent-loop-kit, audited 2026-10-09. It collects what the fold step, which moves subagents into the main agent, will need from each prompt. Four kinds of item are named at its start: hard limits that belong in tools, persona to drop, instructions about other agents, and router rules that conflict. Entries point to prompt files and lines, such as `returns.md:15`.